**Who can link** sets the audience of an OAuth app for Sign in with Claude, which is a beta service. The setting is on the app's **Settings** tab in the Claude Console. One of its choices is your own organization. Select it and save, and the app's status becomes **Active** with no review by Anthropic. Sign-in is then limited to members of that Claude Console organization, and everyone outside it is excluded. Opening the app to other people later can stop members from signing in until Anthropic approves it.